**Self-test: Claude Managed Agents cloud environments**

Answer each item before reading the solution. All items concern the Managed Agents beta, where an environment is the sandbox configuration that sessions reference by ID. Code is Python SDK.

**1. Sessions A and B use one environment ID. A writes `notes.txt`. Can B read it from its filesystem?**
No. Each session receives its own sandbox instance, and sessions share no filesystem state, even when they reference the same environment.

**2. Which call makes an environment read-only and blocks new sessions, and which removes it?**
`client.beta.environments.archive(environment.id)` does the first. `client.beta.environments.delete(environment.id)` deletes the environment.

**3. Networking is `limited`, and two sites are in the environment's `allowed_hosts` list. What else makes the `web_search` tool search those sites?**
List them in the tool's `allowed_domains` too. The Java and PHP name is `allowedDomains`, and the C# and Go name is `AllowedDomains`.

**4. With `unrestricted` networking, which hosts are out of reach?**
Only those on a general safety blocklist. Because the blocklist is not an allowlist, every other site remains reachable, and the agent's actions on those sites are not limited by it.

**5. True or false: an `unrestricted` agent told only to fetch URLs cannot alter anything outside its sandbox.**
False. Some sites change data on a plain fetch. The `bash` tool can also send any request, which lets the agent post data, submit forms, call APIs and run scripts that modify external data.

**6. On whose behalf does that agent act, and what follows?**
Yours. It can create accounts and records on a site, or violate that site's terms of service.